The 2026 State of AI Agents Report included a finding on economic returns. In the survey of over 500 technical leaders that Anthropic ran with the research firm Material, 80% of organizations reported that their AI agent investments were already delivering measurable economic returns. The figure reflects what the organizations themselves reported, and Anthropic published it on December 9, 2025.